One pair of OAuth scopes serves two different Zoom Revenue Accelerator endpoints. `zra:read:list_conversations`, along with its admin form `zra:read:list_conversations:admin`, is what List conversations uses. According to the granular-scopes reference in the Zoom plugin from Anthropic's knowledge-work-plugins repository, the same pair is also assigned to retrieving scheduled meetings, through the endpoint named List scheduled meetings.